Part of the network allowlist for Claude Desktop with Claude for Government depends on what the agency itself has configured. A telemetry collector needs access if one has been set. Each connector configured on the Config page needs its address opened, and Microsoft 365 counts when that connector is set up. Package registries and similar destinations need access too, namely whichever hosts the agency has added to Allowed network hosts.